A hobbyist named Tomasz wants to write his first Model Context Protocol (MCP) server, a small program that answers questions about his board game collection. He has heard that messages could travel over HTTP requests or WebSockets, and he has spent an evening wondering which channel to begin with instead of writing any code.

The usual starting point is the stdio transport. In MCP, a transport is the channel that carries JSON messages between client and server, and stdio is the one most commonly used when first developing an MCP server or client. The approach is straightforward: the client launches the server as a subprocess, and the two communicate through standard input and output streams. Its condition is that client and server run on the same machine, which is easy for Tomasz to meet on his own laptop.